**Restream in the Claude Marketplace**

Restream is a plugin listed in the Claude marketplace at claude.com/marketplace/plugins/restream. Its purpose, in the words of its tagline, is to "create and manage live streams on 30+ destinations," and the work happens directly from Claude. The listing says that a user can schedule, broadcast and manage live streams across more than 30 platforms, and it gives YouTube, X, LinkedIn and Twitch as examples.

The listing describes the plugin as "an AI-powered streaming agent that gets you live everywhere with less clicking." It presents the plugin as a way to make Restream a native part of a user's AI workflow.

The plugin's capabilities come as named tools, and seven of them concern events and their destinations. Four deal with events themselves:

- `create_event`
- `edit_event`
- `get_event`
- `list_user_events`

Two deal with event destinations, where the tagline uses "destinations" for the places a stream goes:

- `edit_event_destination`
- `list_event_destinations`

The seventh is `enable_event_external_scheduled_broadcasts`, whose name refers to external scheduled broadcasts for an event.

These seven tools correspond to the scheduling and management side of the plugin. The names follow a pattern in which a verb such as `create`, `edit`, `get`, `list` or `enable` comes first and the object follows, so the name of each tool indicates both the action and the thing it acts on.